An unlisted channel, in Claude Tag API terms, is a Slack channel that doesn't appear in the API's channel lists. Its absence means that it hasn't been set up, since the lists hold only channels that are. An unlisted channel stores no settings, so it follows its workspace: if the workspace turns Claude off, the channel holds no value of its own that says otherwise. The Claude Tag API is in beta and available to Claude Enterprise organizations only.